The head of internal communications at a bookstore chain sees that merchandising's AI trial is going well, yet marketing and store operations have barely heard of it.

Anthropic's Enterprise AI Transformation Guide for Retail advises designing pilots that reveal possibilities beyond their immediate scope. For example, it says that when marketing sees merchandising succeed with demand forecasting, marketers begin imagining campaign performance prediction and trend analysis.

To speed that transfer of insight, the guide recommends structured opportunities for cross-functional learning, such as a monthly "AI Showcase" where pilot teams highlight their projects. Sessions should include three things: live demonstrations of AI capabilities in customer interactions or merchandising processes; before-and-after comparisons of productivity or conversion metrics; and open discussion of the brand consistency, customer privacy and quality control approaches discovered during implementation.